An inbound demand is triaged in Claude for Legal, with options and a cross-check against the portfolio, by `/litigation-legal:demand-received`. Outgoing demands have two commands in Anthropic's litigation-legal plugin. Parties, facts and leverage are gathered as pre-drafting context by `/litigation-legal:demand-intake`, and the letter itself, with its FRE 408 gate and .docx output, is drafted by `/litigation-legal:demand-draft`. An attorney reviews, verifies and takes responsibility for any letter that goes out.